**Sending the request and seeing what comes back**

Luka, a hobbyist building a C# game about running a bakery, wants Claude to write lines for his customers. He has a client and a filled-in request, but nothing happens yet, because he has not found the call that sends it.

In the Anthropic SDK for C# (the `Anthropic` NuGet package, version 10 or later), that call is `client.Messages.Create`. It takes a `MessageCreateParams` object, which describes the request, and it is awaited:

```csharp
using System;
using Anthropic;
using Anthropic.Models.Messages;

AnthropicClient client = new();

MessageCreateParams parameters = new()
{
    MaxTokens = 1024,
    Messages = [new UserMessageParam("Greet a baker as a hungry customer.")],
    Model = Model.ClaudeOpus5_6,
};

var message = await client.Messages.Create(parameters);

Console.WriteLine(message);
```

The awaited result lands in `message`, and `Console.WriteLine(message);` prints it so Luka can inspect the response.